**Briefing: questions the support-desk audit left for owners**

Anthropic's single-agent-loop-kit repository contains an example plan from a 2026-10-08 audit of a sample support desk for a made-up retailer. The plan proposes collapsing a router and its specialist subagents into a single loop, and it lists open questions for the system's owners. Several are summarized here.

**Diagnostics.** The audit gave the `diagnostics` subagent the verdict `as-tool`, meaning that the main agent would call it as a tool. The plan asks whether `fetch_device_logs` could return only ERR/WARN lines, or search the log. If it could, diagnostics may be a `fold` (absorbed into the main agent) with a better tool instead.

**Router team rules.** The router prompt contradicts itself: one rule puts orders first and another puts shipping first, and a returns-first rule clashes with mixed requests. Owners are asked which rule wins, though the plan observes that most of the conflict disappears once there is no routing.

**Account.** The account prompt says never to print a full street address. The plan asks whether it is acceptable to mask the address in the `get_account` output rather than rely on the prompt.

**Returns.** The plan moves the return eligibility check into the `create_return` tool and asks who signs off on that move.

**Subagent tool dispatch.** The audit found a flaw that predated the work: `subagents._run_tools` passed any tool name to the backend, not just the tools the agent had declared. According to the plan, it goes away as the remaining subagents fold, or it can be fixed on its own.